A spreadsheet add-on launched with customer traffic running in its organization's built-in **Default** workspace, and the team now wants a dedicated one. The add-on uses Linked billing (beta, Claude API), so customers pay for Claude usage through their own Claude organization.

Requests with a customer's own access token run in the OAuth app's default workspace. Moving it takes these steps, in order:

1. Make sure that the operator service account, which bills linked customers, is a member of the new workspace.
2. On the app's **Client authentication** tab in the Claude Console, click **Change workspace**, select the workspace, and click **Save**.
3. Wait a few minutes for the change to reach `auth.claude.com`.
4. Refresh the OAuth tokens of every customer who has a refresh token.
5. Have each customer without one approve again with the same scope, staying linked.

Any archiving of the earlier workspace comes last.